The Messages API and the Message Batches API on Claude Platform divide retry work differently when the key management service behind a customer-managed key (CMEK) can't be reached. A CMEK is the encryption key you hold yourself, available via Enterprise Frontier Safeguards (beta) or Enterprise Data Controls. Failing Messages API requests return a 503 error with the code `cmek_key_unreachable`, and the caller can retry them. The Message Batches API does the retrying for you, continuing until the key is available or the batch expires.